The 3P updates guide in the internal-comms skill of anthropics/skills tells Claude to make sure it knows the team name before writing a Progress, Plans, Problems report, and to ask the user if the name is not specified. If Claude has no access to Slack, Google Drive, email or calendar, it can ask the user what to cover. When the user hands over the content directly, Claude's job is mostly formatting.